Midway through a genealogy research tool, a developer's dispatcher throws an error because a request from `claude-opus-5` names a web address but not the tab to load it in. The developer also wonders how many handlers to plan for.

Anthropic's browser use tool answers both points. Its `browser_toolset_20260801` entry declares 31 member tools (individual browser actions), 27 of them available by default. A call's `input` holds exactly the parameters documented for that member; `navigate`, for instance, takes `url` and an optional `tab_id`. This call is valid:

```json
{
  "type": "tool_use",
  "id": "toolu_01D7FLrfh4GYq7yT1ULFeyMV",
  "name": "navigate",
  "toolset_name": "browser",
  "input": { "url": "https://example.com/parish-records" }
}
```

Wherever `tab_id` is optional and absent, the call targets the active tab, so the dispatcher should use that tab instead of failing.